The Claude Team plan includes everything in the Pro plan. Members get access to all available models, to Cowork, and to Claude Code, which takes delegated coding tasks from concept to completion directly from the terminal. Projects, knowledge bases and collaboration features are included. So is a 200k context window, giving room for long documents, complex topics and multi-step conversations. Priority access during high-traffic periods and early access to new features come along as well.